A cloud architect named Bryn has pointed Claude Code at an LLM gateway, a relay service that here forwards to Amazon Bedrock. The upstream rejects requests over beta fields, the parts of a request tied to pre-release capabilities. Bryn's first idea is a gateway rule that rewrites each request.

A gateway for Claude Code is supposed to forward headers and the body unchanged, so the change belongs on the client. The environment variable `CLAUDE_CODE_DISABLE_EXPERIMENTAL_BETAS` stops Claude Code from sending pre-release capability headers and body fields.

It is a conditional part of a gateway rollout: include it when the gateway forwards to an Amazon Bedrock or Google Cloud's Agent Platform upstream that rejects beta fields. Bryn adds it to the variables distributed to developer machines, through managed settings or by having developers set it themselves.